**Q: I keep seeing mentions of a redesigned Anthropic Console. What was the redesign meant to do, and who got access?**

Anthropic redesigned the Anthropic Console to serve as one place to build, test, and iterate on an AI deployment with Claude and with your teammates. The company announced the change in a post titled "Get to production faster with the upgraded Anthropic Console." Access was broad: the post said the upgraded Console was "now available to all users," and it pointed people to log in to get started or to read the documentation to learn more.